**Q: I work on subscription products, so signups alone don't impress me much. Did lawyers who tried Law&Company's SuperLawyer end up paying, and did they stick around?**

Anthropic's case study on Law&Company gives figures for both. SuperLawyer, the Claude-powered AI legal assistant for South Korean lawyers, achieved a 60.2% free-to-paid conversion rate, meaning the share of free users who became paying ones. It also recorded 79.1% second-month retention. For scale, the same case study reports that SuperLawyer attracted 6,000 users, 20% of South Korea's practicing lawyers, within 180 days.